Omar makes a trip-planning tool that appears inside Claude. He added a text box reading "Ask about your trip" at the bottom and fixed the card's height so the itinerary scrolls within it. Testers don't know which of the two text boxes to type in, and they find a scrollbar inside a scrolling conversation awkward.

Both choices go against Anthropic's design guidelines for MCP Apps, the interactive interfaces that appear in Claude's conversational flow. An MCP App should not include chat inputs or conversational UI that replicate Claude's own features, so the text box should be removed and questions left to the conversation. Nested scrolling should be avoided too, because an inline card, the compact component embedded directly in the conversation, should auto-fit its content height. Omar drops the fixed height and trims the itinerary to a brief summary.